**Q: Sometimes Claude refuses a request and I end up writing my own retry loop against a second model. Can the API do that for me?**

Yes. The feature is called server-side fallback: when a request is refused, the Claude API retries it on another model and hands you back a single response. You don't have to catch the refusal and make the second call yourself.

Server-side fallback is in beta, so your request needs the beta header `server-side-fallback-2026-07-01`. It is offered in two places, both as a beta: the Claude API and Claude Models on Google Cloud (Anthropic managed). The retry is configured through the request's `fallbacks` field.